Two naming styles meet in one line when TypeScript code counts Claude tokens. The value to read has an underscore: `.input_tokens`. The method that produces it has a capital letter in the middle instead, unlike Python's `count_tokens`. In the Anthropic TypeScript SDK that method is `client.messages.countTokens`, where `client` is the SDK client and `model` and `messages` are already defined:

```typescript
const tokens = (await client.messages.countTokens({model, messages})).input_tokens;
```